**`additionalContext` for `PostToolUseFailure`**

`additionalContext` is the event-specific output field of Claude Code's `PostToolUseFailure` hook, which runs after an executing tool fails. Its string value is added to Claude's context alongside the error. A hook can return it in addition to the JSON output fields that are available to all hooks, nested inside `hookSpecificOutput`:

```json
{
  "hookSpecificOutput": {
    "hookEventName": "PostToolUseFailure",
    "additionalContext": "Additional information about the failure for Claude"
  }
}
```